**Reference table: secrets and request values in a preserved-thinking replay**

Preserved thinking, on models such as Claude Fable 5.1 and Claude Opus 5.5, makes the Claude API verify that the conversation before a replayed `thinking` block is unchanged. Teams test it by saving request bodies (captures) and replaying them with `drop_block_probe.py`, which works against the first-party Claude API only. The table shows where each sensitive item ends up.

| Item | Treatment |
|---|---|
| `anthropic-beta` header | Captured; the sole header that is |
| `x-api-key`, `Authorization` | Never captured |
| MCP server `authorization_token` | Stays in the body and is replayed as sent |
| Message content | Absent from the probe's `--json` output |
| Conversation-check 400 | Stored in `--json` as a reconstruction |
| Any other error | Stored in `--json` as type and field path |

*Headers.* The probe looks at the body and `anthropic-beta` only. If it finds a credential in a capture, it warns.

*MCP token.* The connector's tools are among the things the check compares, so the token goes out as the application sent it. Make the captures with a test-scoped token, then rotate it.

*Report fields.* `--json` holds request ids, statuses, entries, headers, digests, token counts and file names. Search it for part of your key or token before anyone else receives it.

*Errors.* For the check's own 400s, the report rebuilds the fixed form from the block path, the fixed clause and the first-changed-message diagnostic, and never copies the server's line. Other errors are cut down because validation messages may echo request values. Their full text still appears on the terminal.